**`chat:increaseEffort` and `chat:decreaseEffort` in Claude Code**

`chat:increaseEffort` moves Claude Code to the next higher effort level for the current session. Its default shortcuts are Shift+Up, Ctrl+X = and Ctrl+X Ctrl+=. `chat:decreaseEffort` moves to the next lower effort level for the current session, with the defaults Shift+Down, Ctrl+X -, Ctrl+X Ctrl+- and Ctrl+X Ctrl+_. Both actions belong to the `Chat` keybinding context, the main chat input area.